A web developer built an office dashboard that shows Zoom meeting details, and every page refresh asks Zoom for the same data again. The rate-limits reference in the Zoom plugin from Anthropic's knowledge-work-plugins repository recommends caching Zoom API GET responses. Its example, `cachedGet`, keeps a `Map` keyed by URL, and each entry holds the response data and a timestamp. `CACHE_TTL`, the time an entry stays valid, is 60000 ms, or 1 minute. Within that minute the function returns the stored data without calling Zoom; after it, the function fetches again and replaces the entry.

```javascript
const cache = new Map();
const CACHE_TTL = 60000;  // 1 minute

async function cachedGet(url, options) {
  const cached = cache.get(url);
  if (cached && Date.now() - cached.timestamp < CACHE_TTL) {
    return cached.data;
  }
  
  const response = await fetch(url, options);
  const data = await response.json();
  
  cache.set(url, { data, timestamp: Date.now() });
  return data;
}
```